**A draft pull request with no approval status**

You open a draft pull request on GitHub, scroll to the list of checks at the bottom of the **Conversation** tab, and find nothing that reports who still has to approve. Being a draft is one reason a pull request can be without that check entirely. The absent check is the one named **Claude Approvals**, which the Claude Approvals feature puts only on pull requests that it evaluates.